**`github_repository` resource in Claude Managed Agents, no `checkout`, no `mount_path`. Which branch do I get, and where?**

You get the repository's default branch, cloned to `/workspace/<repo-name>`. Those two fields are optional, and these are their defaults. The other three fields of the resource are required: `type`, `url` (the GitHub repository URL) and `authorization_token` (a GitHub Personal Access Token with repository access).

This Python entry for a session's `resources` list is complete:

```python
{
    "type": "github_repository",
    "url": "https://github.com/owner/repo",
    "authorization_token": os.environ["GITHUB_TOKEN"],
}
```

Because the repository here is named `repo`, its default branch ends up in `/workspace/repo`. Add `checkout` for another branch or a commit, and `mount_path` for another directory.